Halfway through configuring a plugin, a securities lawyer gets pulled into an urgent meeting and does not want to lose his answers. In the corporate-legal plugin from Anthropic's claude-for-legal repository, he can say "pause," "stop" or "let me come back to this," an option the cold-start-interview skill tells Claude to mention up front. Claude is then to write a partial configuration to `~/.claude/plugins/config/claude-for-legal/corporate-legal/CLAUDE.md` with this comment at the top:

```
<!-- SETUP PAUSED AT: [section name] — run /corporate-legal:cold-start-interview to resume -->
```

Unanswered fields get `[PENDING]` markers, which are distinct from `[PLACEHOLDER]` markers. His progress is saved this way, and running `/corporate-legal:cold-start-interview` later picks up where he left off.